A developer at a law firm is building an evidence archive of employees' Claude conversations and files each record under the author's email address. After several associates leave, some records arrive with no email and the filing step crashes.

The archive reads from the Compliance API's local session endpoints, available only to Claude Enterprise organizations, which return sessions that ran on users' machines. The stable key there is `user.id`: it is always set and remains after the account is deleted. `user.email_address` becomes `null` once the account is deleted or the person no longer belongs to an organization the key can read. `workspace_id` is also nullable, for sessions with no associated workspace.

```json
{
  "workspace_id": null,
  "user": {
    "id": "user_01HqRsTuVwXyZaBcDeFgHiJk",
    "email_address": null
  }
}
```

The developer should file records by `user.id` and make both other columns optional.